**Comma-separated rows with no introduction, on a model without prefill**

An export tool wants Claude's reply as comma-separated rows and no opening pleasantries, and its model, `claude-opus-5-6`, rejects prefills (developer-written `assistant` text at the end of `messages`). JSON with a schema would call for structured outputs, but this format is something else. The tool spells out the layout in words, requests a direct answer, and then verifies the text in code, since the start of the reply isn't guaranteed the way a prefill guarantees it. Those words go in the Messages API's `system` field, the system prompt.